**My understanding is that when Claude pulls a two-step code out of my email during a browser task, Claude itself can see the code, and I can enter it by hand if I prefer. Is that right?**

That's correct. Anthropic's December 18, 2026 changelog states that Claude can see the verification codes it finds, so you can type one yourself instead whenever you'd rather. A verification code card shows the found code along with three buttons: Dismiss, Type it instead, and Fill in. Claude fills the code only with your OK, and the Type it instead button is there for the times you want to enter the code on your own.